**Converting only some pages of a PDF to images**

When only pages 2 through 5 of a PDF need to become JPEG images, a start page and an end page can be added to the conversion command:

```bash
pdftoppm -jpeg -r 150 -f 2 -l 5 document.pdf page  # Converts only pages 2-5
```

The starting point is set by `-f` followed by a page number, and the stopping point by `-l` followed by a page number. Both are `pdftoppm` options, listed in the DOCX skill (custom instructions for Claude on Word documents) that appears in Anthropic's article "How to create Skills," dated November 19, 2025.